A university's desktop support lead, Helen, wants to move 300 staff machines to a Google-billed Claude service in one change, without a flood of tickets from outdated apps or blocked traffic.

The service is Claude Models on Google Cloud (Anthropic managed), and she will configure it for Claude Desktop on 3P in the Enterprise Admin Console. Three preparations come before any console setting. First, she updates every device to Claude Desktop 19.9903.0 or later, or 19.28495.1 or later if staff will use in-app Google sign-in, where users click **Sign in with Google Cloud** in the app. Second, she allows in the firewall the hosts on the **Google Cloud (Anthropic managed)** tab under Inference provider hosts. Third, she sets up the authentication method and tests the connection in the app on a device that the console doesn't manage.